**Keeping `values.yaml` truthful about which tunnel it serves**

Accuracy, not survival of the tunnel, is the reason to edit the ID when leaving chart 1.x of a Helm-deployed Claude Platform MCP tunnel (research preview). The `mcp-tunnel` Secret already stores the ID, and the setup component reuses it when it runs again, so an unset value does no harm. Still, before upgrading, delete `api.wif.tunnelId` and carry its `tnl_...` value to the location that chart 2.0.0 introduced, `tunnel.id`.